A data engineer in Sydney loads daily Claude usage into a warehouse and needs to know exactly which hours each row covers before joining it to tables kept in local time.

Every entry from the Claude API's Get Activity Summaries endpoint, `GET /v1/organizations/analytics/summaries`, states its own aggregation period. `starting_at` is the inclusive start and `ending_at` is the exclusive end. Both are UTC midnight in RFC 3339 format. The entry for January 15, 2026 contains:

```json
{
  "starting_at": "2026-01-15T00:00:00Z",
  "ending_at": "2026-01-16T00:00:00Z"
}
```

The day boundaries follow UTC, not Sydney time. Because the end is exclusive, she labels each row by `starting_at`. Her organization must be on a Claude Enterprise plan, and her API key needs the `read:analytics` scope.